Three values pick out the Anthropic-provided Agent Skill for creating presentations: the type `anthropic.SkillParamsTypeAnthropic`, the skill id `"pptx"`, and a version such as `anthropic.String("latest")`. The Anthropic Go SDK sends them on the non-beta `client.Messages.New` call inside the container settings, alongside the required code execution tool. The struct that groups the three values is `anthropic.SkillParams`.

```go
response, err := client.Messages.New(ctx, anthropic.MessageNewParams{
    Model:     "claude-opus-5-6",
    MaxTokens: 16000,
    Container: anthropic.MessageCreateParamsContainerUnion{
        OfContainers: &anthropic.ContainerParams{Skills: []anthropic.SkillParams{
            {Type: anthropic.SkillParamsTypeAnthropic, SkillID: "pptx", Version: anthropic.String("latest")},
        }},
    },
    Tools: []anthropic.ToolUnionParam{
        {OfCodeExecutionTool20260521: &anthropic.CodeExecutionTool20260521Param{}},
    },
    Messages: []anthropic.MessageParam{
        anthropic.NewUserMessage(anthropic.NewTextBlock("Create a 3-slide presentation on X")),
    },
})
```